# Worked example: planning a weekend hike with the AllTrails connector in Claude

Anthropic's April 23, 2026 announcement of everyday-life connectors for the Claude apps used a hiking request to show how connectors behave. A connector is a link that lets Claude access an outside app for the user. The steps below follow that example and the behavior Anthropic described around it.

**Step 1: Connect the app.** Claude suggests relevant connectors as the user works. Installing one takes a click on desktop or a few taps on mobile. After AllTrails is connected, it is available in every conversation.

**Step 2: Ask.** The user asks Claude to recommend a weekend hike. AllTrails surfaces trails nearby that match the user's preferences, and the results appear inside the conversation.

**Step 3: Refine.** Without leaving the thread, the user narrows the recommendations by asking for something shorter, more scenic or dog-friendly.

**Step 4: Choose among apps when several apply.** Some questions could be answered with more than one connected app. In that case Claude shows them all and lets the user pick. According to Anthropic, the options are ranked by what is most useful to the user.

**Step 5: Confirm any booking or purchase.** Suggesting connectors and making recommendations is Claude's part, while the user stays in control of its actions. Should the planning lead to a booking or a purchase on the user's behalf, Anthropic says Claude is designed to check with the user first.